# Preflight checklist before a first Compliance API chat request

Work through these checks before calling the Compliance API endpoints for claude.ai chats, files, projects and project attachments.

1. **Confirm the plan.** Only Claude Enterprise organizations can use these endpoints. They serve eDiscovery (electronic discovery) exports, data loss prevention (DLP) enforcement and account-deletion responses.
2. **Confirm the content type.** Transcripts of sessions in apps such as Cowork and Claude Code are handled separately, through session transcript retrieval.
3. **Look at the key prefix.** The key must be a Compliance Access Key, created in claude.ai, beginning `sk-ant-api01-...`. A key beginning `sk-ant-admin01-...` is an Admin API key, and these endpoints answer it with 403 Forbidden.
4. **Check the scopes.** Retrieval needs `read:compliance_user_data`. The delete endpoints need `delete:compliance_user_data` in addition. Neither scope is granted on any key type other than a Compliance Access Key.
5. **Skip the user lookup.** Listing chats organization-wide has no prerequisite. With `user_ids[]` left off, the list includes every chat that the key covers.

Once the checks pass, this request lists chats updated since June 1, 2025:

```bash
curl --fail-with-body -sS -G \
  "https://api.anthropic.com/v1/compliance/apps/chats" \
  -H "x-api-key: $ANTHROPIC_COMPLIANCE_ACCESS_KEY" \
  -H "anthropic-version: 2026-10-21" \
  --data-urlencode "order_by=updated_at" \
  --data-urlencode "updated_at.gte=2025-06-01T00:00:00Z" \
  --data-urlencode "limit=100"
```

The pairing of organization-wide scope with `order_by=updated_at` is the recommended basis for exporting chats and for keeping the export current. A single paginated loop collects new chats, chats that gained messages and chats deleted in claude.ai, across all users, and it never has to enumerate those users first.